A sales-enablement specialist has improved the plugin her company's account managers use in Claude, and she asks the tooling team how the update reaches them. The team uses Create Plugin Version, a beta endpoint of the Claude API, which adds a version to an organization-owned Plugin by uploading the new version's files:

```
POST /v1/organizations/plugins/{plugin_id}/versions
```

The new version becomes the one served to members, with one exception: a Plugin whose served version has been pinned. Pinning happens when someone chooses the served version with Update Plugin, `POST /v1/organizations/plugins/{plugin_id}`, for example in a rollback. After that, an upload through this API is stored while the served version stays the same. If account managers still see the old behavior after the upload, an earlier pin would explain it.